Microsoft Foundry (hosted on Azure) carries over half of the per-message effort list from Microsoft Foundry (hosted on Anthropic). After such a move, this Messages API beta, which sets a new effort level for later turns, remains available on Claude Opus 5.5, Claude Opus 5, Claude Sonnet 5.6, Claude Sonnet 5.5 and Claude Haiku 5.5. The other five models on the Anthropic-hosted list have no Azure-hosted entry: Claude Fable 5.2, Claude Fable 5.1, Claude Mythos 5.2, Claude Mythos 5.1 and Claude Opus 5.6.